A request to Claude Code can carry its own definition of success. For performance, give numbers: `optimize the search query to bring p95 latency from 2s down to under 500ms`. For layout, give the measurement: `the login button extends 20px beyond the card border on mobile. fix it.` For a rewrite, state what is preserved: `port this Python module to Rust, keeping the same public API and test behavior`. The prompt library lists these as "Optimize against a measurable target", "Fix a precise visual bug" and "Port code to another language".